**LetsFG's language coverage**

The LetsFG plugin, which searches for and books flights and hotels through Claude, works in 15 languages according to its Claude marketplace listing. The listing illustrates this with four sample phrases: "tanie loty", "vuelos baratos", "günstige Flüge" and "vols pas chers". It gives the count and those examples without naming all 15 languages.